**Powerful or simple: the choice in traditional automation tools**

Security and IT teams using traditional automation tools face what Anthropic's customer case study calls an impossible trade-off. Powerful platforms demand engineering expertise, while simple tools fall short on complex, multi-step security operations. The case study's subject, the workflow platform Tines, is described as removing the need to choose, because it pairs the simplicity of no- and low-code building with power, security and flexibility at enterprise grade.